`left_mouse_down` and `left_mouse_up` are fine-grained mouse control actions in Claude's computer use tool, which lets Claude operate a desktop. They are the recommended way to select individual cells in a spreadsheet, along with modifier-key combinations. Spreadsheet interaction remains one of the tool's limitations, and a complex operation might still take more than one attempt.